**`npm pack --ignore-scripts` for Claude Code plugins**

`npm pack --ignore-scripts` is the command that Claude Code uses, as of version 2.1.275, to fetch plugins installed from an npm source.

```bash
npm pack --ignore-scripts
```

The fetched plugin is also integrity-verified. The consequence of this change is that a package's install scripts no longer run when the package is installed as a Claude Code plugin from an npm source.